**Q: Structured outputs, strict tool use, async tools: any fine print, or do they work wherever Claude is sold?**

All three are GA on the Claude API, Claude Platform on AWS, Amazon Bedrock, Vertex AI and Microsoft Foundry. The fine print concerns your organization, your model and the type of tool.

Structured outputs and strict tool use are unavailable for Claude Fable and Claude Mythos models when the organization is a CMEK organization. If that describes your account, check the model family before relying on either feature.

Async tools apply to custom tools only, meaning the tools that you define yourself, and they have their own list of supported models, so confirm that yours is on it. For models that Bedrock serves only on `bedrock-runtime`, such as Claude Opus 5.6, that endpoint's own limits also apply.